# Briefing: Salesforce in Claude (beta)

**What was announced.** Anthropic's Claude for sales page announced Salesforce in Claude as a beta. In it, Claude works from a seller's book of business, the accounts that the seller handles, using 37 pre-built skills. The skills cover everything from renewal prep to meeting follow-up.

**Where actions go.** Every action lands back in Salesforce, and it does so under the seller's existing permissions.

**How it fits with other tools.** Claude connects to Salesforce through Salesforce's connector, and to HubSpot through the HubSpot connector. Anthropic lists both among the revenue tools Claude can reach, together with Gong, Fireflies, Clay, ZoomInfo, Apollo, Outreach, Docusign, email and calendar. It says these connections remove the need to copy-paste, switch tabs or re-explain context.

**What customers say.** Two executives give testimonials on the page.

- David Eckstein, Chief Financial Officer: "With Salesforce in Claude, our sellers turn live data into meeting briefings in seconds instead of hours. As our sales team grows, every new rep starts with a full picture of the law firms we serve."
- Alexa Vignone, President and Chief Revenue Officer: "With Salesforce in Claude, sellers can start the day with the pipeline review already done and the account history already there. That time goes straight back into customer conversations."

**Security terms.** For sales teams generally, Anthropic states that Claude offers enterprise security and full audit trails. Its statement on training has a condition attached: no training on customer data by default on Team and Enterprise plans.